`CLAUDE_CODE_DISABLE_BG_STABLE_PATH` applies to Claude Code v2.1.295 or later on macOS with the native installer. Set to `1`, it runs the host process of each background session from the installed binary instead of `~/.local/share/claude/ClaudeCode.app`. As a consequence, macOS may prompt again for permissions such as folder access, including after every update. Define this environment variable in the `env` block of user settings, in a managed settings file, or in an MDM policy. Do not set it in your shell.